Anyone comparing eval variants of a Claude app wants to know what was edited and the reasoning for the edit. The claude-api skill's full viewer can show both, in a drawer reached from the Summary table, but only if every variant other than the baseline supplies the material on disk. A variant that lacks it gets an empty drawer. The files that provide the diff and rationale are `change.md` / `change.patch`.